**Q: The workspace we use for production has Anthropic Human Review turned off. Can it be the billing workspace for our iPhone app's App Attest traffic?**

No. App Attest, which lets genuine iOS and macOS app installations call the Claude API from the device, doesn't work in a workspace where Anthropic Human Review is turned off. You need a workspace without that setting turned off.

Settle this before you register the app. When you create the app integration (your app's registration in the Claude Console), the workspace you select in the **Workspace** dropdown menu is the one billed for the app's usage. An integration belongs to exactly one workspace, and you can't change that workspace afterward.